**`assertion` in a manual EKS token exchange**

`assertion` is the JSON field that carries the pod's projected token when you test Workload Identity Federation against the Claude API directly, without an SDK. Run this inside the EKS pod:

```bash
JWT=$(cat "$ANTHROPIC_IDENTITY_TOKEN_FILE")

curl -sS https://api.anthropic.com/v1/oauth/token \
  -H "content-type: application/json" \
  -d @- <<JSON
{
  "grant_type": "urn:ietf:params:oauth:grant-type:jwt-bearer",
  "assertion": "$JWT",
  "federation_rule_id": "$ANTHROPIC_FEDERATION_RULE_ID",
  "organization_id": "$ANTHROPIC_ORGANIZATION_ID",
  "service_account_id": "$ANTHROPIC_SERVICE_ACCOUNT_ID",
  "workspace_id": "$ANTHROPIC_WORKSPACE_ID"
}
JSON
```

A working setup returns an `access_token` that starts with `sk-ant-oat01-` and an `expires_in` value in seconds.